**Logging who was spawned, who was briefed and who reported**

To watch a Claude Managed Agents (beta) orchestrator at work from Python, you need the right field for each event. A spawned worker is identified by `ev.agent_name` and `ev.session_thread_id`, the recipient of a brief by `ev.to_agent_name`, and the author of a report by `ev.from_agent_name`. Overwrite a variable on each non-empty `agent.message` to end up with the final answer, and stop at `session.status_idle`. The events come from `client.beta.sessions.events.stream`.

```python
# client = anthropic.Anthropic(); session was created for the orchestrator
answer = ""
with client.beta.sessions.events.stream(
    session.id, betas=["managed-agents-2026-04-01"]
) as stream:
    for ev in stream:
        match ev.type:
            case "session.thread_created":
                print("spawned", ev.agent_name, ev.session_thread_id)
            case "agent.thread_message_sent":
                print("brief to", ev.to_agent_name)
            case "agent.thread_message_received":
                print("findings from", ev.from_agent_name)
            case "agent.message":
                text = "".join(b.text for b in ev.content or [] if b.type == "text").strip()
                if text:
                    answer = text
            case "session.status_idle":
                break
print(answer)
```